An admin for a retailer's inventory-forecasting assistant has two questions after enrolling one Claude Console organization in Enterprise Frontier Safeguards (EFS), which is in beta on Claude Platform. He wants to stop the activity recording that began at enrollment, and the sister brands want to know if it reached them, since all sit under one parent organization.

The recording comes from the Compliance API, which accepting the EFS terms turns on. In a Claude Console organization that has EFS, he can't switch the Compliance API off himself. For the sister brands, sharing a parent doesn't carry it over: it spreads neither up to the parent organization nor across to the other organizations beneath it. A Verification Portal profile is a different matter, because eligible organizations linked there do get the Compliance API on acceptance.